After `/clear`, a Python Agent SDK application has a fresh conversation, but its connection has not ended. For cases like this, where the conversation is swapped out without disconnecting, version 0.2.137 and later of the Python Agent SDK emit a message the application can detect. Its class is `ConversationResetMessage`, checked for in this illustrative fragment:

```python
def handle(message) -> None:
    if isinstance(message, ConversationResetMessage):
        print("Conversation replaced for session", message.session_id)
```